At a property management company, one employee reads every tenant message each morning and forwards it by hand: leaks to maintenance, rent questions to accounting, noise disputes to the building manager. A developer asked to automate this does not know how to frame the job for Claude.

The job is ticket routing, and with the Claude API it is treated as a classification task. Claude analyzes what a support ticket says and places it in one of a set of categories that the developer has defined in advance. Those categories can rest on issue type, urgency, required expertise or other relevant factors.

For the property company, that means settling on the categories first, then writing a prompt that contains the tenant's message and lists the valid labels. Claude supplies the label, and the application's code uses it to decide who receives the message.